**Why your own message ID logs matter for Safety Cases**

Connecting a flagged prompt to the individual who wrote it depends on logs that your organization keeps, with message IDs recorded in them. The beta Safety Cases API reports the sender that Anthropic recorded, which is a different thing from the author. On Claude Platform, even the sender type that includes a user ID and email names only an account. That type is `user_actor`, found in the message read's `actor` field.